`--yes` on `ant apply` stands for the user's approval of a Claude Managed Agents sync plan. It matters where no terminal exists, such as a coding agent's shell: there the `ant` CLI prints the plan and exits, applying nothing unless the flag is present. A coding agent should show the user the dry-run plan and add the flag only after the user says to go ahead.

```sh
ant apply --yes agents/<name>.md environments/<name>.yaml
```